Farah has inherited a telehealth-style video app for iPhone from a contractor who left. She opens the project's vendor folder, finds a downloaded Zoom archive, and wants to know whether it is the same build that the guidance she is reading was written against.

The Zoom plugin for Claude, in the anthropics/knowledge-work-plugins repository, answers this in the iOS versioning reference of its video-sdk skill. That reference records two identifiers as package evidence for the Zoom Video SDK on iOS:

- SDK package: `zoom-video-sdk-iOS-2.5.0.zip`
- Internal version file: `v2.5.0(33006)`

The first identifier is the name of the archive, and the second is what the version file inside it reads. Farah can compare both against her copy. If her archive name or internal version file differs, she is holding something other than the package that the reference recorded.